When Claude produces content that could give meaningful help to a cyber, biological, or chemical threat, Anthropic wants to hear about it. Such content falls under harmful outputs, one of the types of model safety issue that Anthropic lists. The person who saw it should file a report on HackerOne with the Model Safety Disclosure Program, checking the program policy first.